Stressed, overwhelmed customer service agents were the reason SK Telecom wanted human-in-the-loop technology that would improve their lives. "This is not meant to replace jobs—it's meant to augment the experience," said Eric Davis, Head of AI Tech Collaboration Group at SK Telecom, in Anthropic's case study on the company's use of Claude. Davis calls this approach "IA," which stands for intelligence augmentation.